A shop owner's weekly report is about to tell him that he is overdue by a minus amount to one distributor. He overpaid that distributor in the spring, and a line about negative lateness would only confuse him.

Under Trap 6 of the QuickBooks report traps file in Anthropic's Small Business plugin, a negative figure anywhere in a QuickBooks accounts payable (AP) aging summary means the trap has fired: credits such as overpayments were netted into the aging buckets. The skill should say that the vendor holds a credit rather than report negative overdue money, and it reads the detail report's rows for the actual bills.

The file calls this the payables twin of a rule in the plugin's `ap-processor` skill, "a vendor total is a net figure." That rule applies the same reading to any aging source, not only QuickBooks.